**Revnu: a growth agent that Claude can delegate to**

Revnu is a connector in the Claude marketplace, listed at claude.com/marketplace/plugins/revnu. Its listing introduces it with one line: "Your AI growth agent for GTM: marketing, sales, SEO, AI search, content, ads and launches." GTM is short for go-to-market, the work of bringing a product to customers, and SEO is search engine optimization.

The connector joins two AI systems. Claude holds the conversation with the user and hands go-to-market work to Revnu, which its listing describes as an AI growth agent that works like a growth hire or a marketing team for a business. A request needs no special format. The user writes in plain words, for instance "get us more customers" or "why aren't signups growing?", and Revnu picks up the job. It brings its own memory of three things: the company, the company's ICP (ideal customer profile, the kind of buyer it targets) and what has worked before. Revnu carries out the work and reports back in the same conversation.

Part of what Claude can delegate is strategy and research. On the strategy side, this covers growth and marketing strategy, positioning, messaging and pricing. On the research side, it covers market and competitor research and researching potential customers.

A limit applies to work that leaves the business. Anything to publish, post, launch or send goes to the user's review queue, and the user approves each item personally in the Revnu app inside Claude.